Runs at `max` effort on a different problem set produced the coding results in the Claude Opus 5.5 system card, so those results cannot be lined up against the solve rates in Anthropic's cost-versus-intelligence measurements. The public leaderboard is not a valid comparison for those solve rates either. The benchmark name is the same in all three places, SWE-bench Pro, but the cost measurements use Anthropic's own harness-compatible subset of its problems.